A product manager for a virtual cooking school reads that the pass admitting a student to a Zoom class expires after ten seconds. He asks the developers whether such a brief window can possibly give anyone time to get in.

The Meeting SDK authorization reference in the Zoom plugin, part of Anthropic's knowledge-work-plugins repository, addresses this. The pass is a JWT (JSON Web Token) signature, and its `exp` claim, the expiration timestamp, is set like this:

```javascript
const exp = Math.floor(Date.now() / 1000) + 10;   // 10 seconds from now
```

According to the reference, a 10-second window is sufficient because the token is generated just before the user joins the meeting. The short expiry is there for security. The reasoning depends on that timing, so the school's server should create each signature at the moment a student goes to join, rather than hours ahead when the class is booked.